**Handoff letter: rules to keep in the desktop agent**

You are taking over our agent, which drives a desktop with Claude Opus 5.5 through the Claude API's computer use toolset, `computer_toolset_20260801`. We handle the tool calls ourselves. The Python and TypeScript SDKs also offer a computer toolset class, in beta. Four rules explain most of our code.

First, don't look for an input schema in the repository. The schema for this tool lives inside Claude's model, so there is nothing to supply and no way to edit it. Our work is execution: the display, the handlers for each action, the processing of tool calls and the agent loop.

Second, the loop watches for member tool calls, which are requests such as `screenshot` or `left_click`. While a response contains them, we run the actions and send the results back. When Claude's response has none, the loop is over.

Third, treat a multi-action turn (a batch) as a sequence. Claude Opus 5.5 plans each step on the assumption that the ones before it succeeded. We therefore execute in the order given and halt at the first failure. Halting applies to execution only: every remaining block is still answered, with "Not executed: an earlier computer action in this turn failed." and `is_error` set to true.

Fourth, tell Claude about failures through a result. If the display is locked or unavailable when a screenshot is requested, we reply with this message, using the `id` of the call:

```json
{
  "role": "user",
  "content": [
    {
      "type": "tool_result",
      "tool_use_id": "toolu_01A09q90qw90lq917835lq9",
      "toolset_name": "computer",
      "content": "Error: Failed to capture screenshot. Display may be locked or unavailable.",
      "is_error": true
    }
  ]
}
```

One caution on changing models: Claude Opus 4.7, Claude Opus 4.6, Claude Sonnet 4.6 and Claude Opus 4.5 support computer use only through `computer_20251124`, which requires a beta header.